# A conversation about adding a second brand's callback

Two engineers maintain a live Linked billing app, built on the beta Claude Platform OAuth service. Their organization buys prepaid credits, so domain checks and Anthropic's review apply.

**Ines:** The homepage is on `example.com`, and the new brand needs a redirect URI on `example.org`. Is that allowed?

**Marc:** On a live app, yes. After you change the homepage or a redirect URI, redirect URIs can be on other domains if our organization proves each one.

**Ines:** So the Claude Console checks only `example.org`?

**Marc:** It checks every domain the app uses, including the ones you didn't touch, and names each that our proven domains don't cover. A name or logo edit wouldn't ask for proof at all.

**Ines:** I added the TXT record and clicked **Check**. It still says **Not proven**.

**Marc:** The DNS change hasn't taken effect, and that can take up to 48 hours. Close the dialog box and make the same edit later. You'll get the same record back until it expires, which is 30 days after the Console first displayed it.

**Ines:** And if I come back after that?

**Marc:** **Check** tells you the record has expired. Click **Get a new record** and add that one to DNS.

**Ines:** Once it reads **Proven**, I click **Save and send**. Suppose Anthropic says no. Does the URI disappear?

**Marc:** It stays in effect. The status turns to **Not approved**, and new connections remain limited to our test users. We couldn't republish, and editing again wouldn't start a review. We'd have to ask Anthropic support for another one.